Organization instructions in Claude Enterprise are a block of guidance included in members' conversations with Claude, on the surfaces that support it. They act as the organization's always-on context. Suitable content includes standing facts, such as who the organization is and how it's structured, and standing instructions, such as the tone for customer-facing writing or a rule that Claude cite the source document whenever it quotes internal material.